**Agent versions in Claude Managed Agents: a textbook account for Ruby**

An agent in Claude Managed Agents is a stored configuration of model, system prompt and tools. Any given version of it is immutable. Changing the agent therefore does not rewrite the version you hold; an update that alters something produces a further version. The Ruby SDK exposes this life cycle under `client.beta.agents`, and the examples assume `client` is an `Anthropic::Client` and `agent` came from `client.beta.agents.create`.

Updating takes the agent ID as a positional argument, then the agent's version and the field to change. The system prompt is spelled `system_:`, with its trailing underscore.

```ruby
updated_agent = client.beta.agents.update(
  agent.id,
  version: agent.version,
  system_: "You are a helpful coding agent. Always write tests."
)
puts "New version: #{updated_agent.version}"
```

The `version` on the result is the newly created one. To review the history, list the versions. `auto_paging_each` walks through all of them, and every item reports its `version` along with an `updated_at` time that accepts `.iso8601`.

```ruby
client.beta.agents.versions.list(agent.id).auto_paging_each do |version|
  puts "Version #{version.version}: #{version.updated_at.iso8601}"
end
```

Archiving is a separate method that needs only the ID. What it returns records the moment of archiving in `archived_at`.

```ruby
archived = client.beta.agents.archive(agent.id)
puts "Archived at: #{archived.archived_at.iso8601}"
```